**Do I have to pick between adaptive thinking and tools? A teammate told me that they don't mix, at least not with more than one tool call.**

Your teammate has it wrong. On Claude Platform, adaptive thinking can be combined with a single tool call or with several tool calls. The part that needs care is the handling of thinking blocks, the blocks that hold Claude's reasoning. When you use thinking with tools, those blocks need to be passed back correctly. Anthropic's cookbook example "Use thinking with tools" addresses both points: it combines adaptive thinking with one or several tool calls, and it shows how to pass thinking blocks back the right way.